**Closing out jobs before saving a conversation**

An astronomy club's Python assistant lost its API connection while stacking telescope exposures. The history, kept for the next night, still claimed that the jobs were running. With async tools on the Messages API, a call's state is read only from the conversation, so settle each call in a `finally` block:

```python
finally:
    unsent = take_finished(0)
    for tool_use_id in running:
        content = f"{targets[tool_use_id]}: This tool call was stopped before it finished. Its outcome is unknown."
        unsent.append({"type": "tool_result", "tool_use_id": tool_use_id, "content": content, "status": "failed"})
    stop.set()
    executor.shutdown(wait=False, cancel_futures=True)
    if unsent:
        add_results(unsent)
```

`take_finished(0)` gathers real results of just-finished calls, `running` holds the rest, `targets` names their work, `stop` is a `threading.Event`, and `add_results` writes to `messages`. No request is sent; this matters if the saved conversation is sent again. Each slow tool needs its own time limit and must stop on the event, child processes included.